No single delivery method is required for getting page-level citations from a PDF with the Claude API. A PDF on disk can be encoded and sent as base64 data, one that is published online can be given as a URL, and one already uploaded with the Files API can be named by its `file_id`. These correspond to the `base64`, `url`, and `file` source types of the `document` block. Whichever is used, the API extracts the PDF's text and chunks it into sentences.